**ZDR eligibility of the MCP connector**

ZDR, short for zero data retention, does not cover Claude Managed Agents (beta), and that includes the MCP connector that links agents to Model Context Protocol servers. One exception exists: self-hosted Managed Agents under Legacy ZDR. A Managed Agents session is a stateful resource, and the transcript of a session persists until you delete it.